**Q: We want to store our agent's run transcripts somewhere searchable so people can dig into failures. I figured we'd just spin something up, but who do we need to talk to first?**

Talk to compliance and platform teams, who usually own this. Anthropic's article "Don't let infrastructure slow down your agent build" calls it the observability platform and puts it on the week-one request list. A transcript records each tool call the agent made, what came back and what it decided next. The request covers approved storage for transcripts, a policy on who can see them and how long they're kept, and a place to host the platform. Two steps can slow it down: deciding how sensitive the transcripts are, and getting approval to deploy.